`Request` and `MessageCreateParamsNonStreaming` are the two Python SDK types that describe an extended output request (beta) on the Message Batches API. Both are imported from beta modules: the first from `anthropic.types.beta.messages.batch_create_params`, the second from `anthropic.types.beta.message_create_params`. The batch below goes to `client.beta.messages.batches.create` with the beta header in `betas` and allows Claude Opus 5.5 up to 300,000 output tokens.

```python
import anthropic
from anthropic.types.beta.message_create_params import MessageCreateParamsNonStreaming
from anthropic.types.beta.messages.batch_create_params import Request

client = anthropic.Anthropic()

message_batch = client.beta.messages.batches.create(
    betas=["output-300k-2026-03-24"],
    requests=[
        Request(
            custom_id="long-form-request",
            params=MessageCreateParamsNonStreaming(
                model="claude-opus-5-5",
                max_tokens=300_000,
                messages=[
                    {
                        "role": "user",
                        "content": "Write a book-length history of lighthouse engineering.",
                    }
                ],
            ),
        ),
    ],
)

print(message_batch)
```